Lex is an AI-powered writing platform that uses Claude to assist writers. It helps professionals, academics and creative writers improve their content and streamline the writing process. Anthropic's customer case study on Lex classifies it as a small company in the entertainment industry, located in North America, and names the Claude Platform as the Anthropic product it uses.